No separate per-use fee arises when Claude calls a `get_weather` function that the developer wrote and executes in their own application. The request is charged for input and output tokens, exactly as an ordinary Claude API request would be, because such a function is a client-side tool. The picture can change once Anthropic runs the tool on its own infrastructure. Tools of that kind are server-side tools, and their specific usage can bring charges in addition to the tokens.